September 1 through September 12 was the period in which students could apply for Anthropic's campus leadership roles, with submissions reviewed on a rolling basis. The commitment covers an entire school year, beginning in September 2026 and ending in June 2027. For Fall 2026, entry is closed. This schedule is that of the Claude Campus Ambassadors program.